The intended use of a workload authorization grant (WAG) is an agent that doesn't act for any one user. An agent that triages all new support tickets is the typical case: it calls the OAuth-protected MCP server under its own identity. WAG is the wrong fit when the agent acts for a specific user, for example to read that person's email. In that case, store the user's token in a vault. The feature belongs to Claude Managed Agents and is a by-request beta on the Claude API.